**Q: New to this. I signed up for Claude Pro on my laptop and can't find any cancel option. Where is it?**

It's in the billing settings. These steps apply to a Pro, Max, or Ultra plan bought on the web version of Claude (claude.ai) or in Claude Desktop for Mac, Windows, or Linux:

1. Log into your account in a web browser, or open the desktop app.
2. Click your initials or name in the lower left corner.
3. Select "Settings" from the menu.
4. Go to Settings > Billing.
5. Click the "Cancel" button.

Do this at least 24 hours before your next billing date to avoid being charged for another period. Your plan stays usable until the current billing period ends.